A developer debugging an agent notices that a long model response looks cut short in the trace viewer. She asks whether a size limit on the export could explain it.

The place to look is `items.traces.max_content_bytes` in the `anthropic_telemetry_destinations` data source, part of the Anthropic Terraform provider. This read-only Number is the most bytes of content that one exported span can contain. When content is longer, the API shortens it to this size before it delivers the span, so the trimming happens before the data reaches her collector.

A `null` value does not mean unlimited. It means that only the API's maximum applies. The destination's own limit takes effect when its `traces.content_mode` is `content`, so she reads that attribute alongside the number.